During screen-recorded tutorials, Tomás finds the rotating one-line hints distracting. They appear under the spinner while Claude works, with text such as "Use /config to change your default permission mode (including Plan Mode)". He has been cropping them out in his video editor.

Claude Code has a setting for these tips, `spinnerTipsEnabled`. Setting it to `false` in the user settings file, `~/.claude/settings.json`, turns them off for him in every project on that machine:

```json
{
  "spinnerTipsEnabled": false
}
```

User settings are the lowest precedence level, so any higher source that sets the key to `true` brings the tips back. Those sources are shared project settings, project local settings, the `--settings` flag, and managed settings from his organization. If tips reappear, `/status` lists the sources in use.